Campaign teams at an environmental nonprofit form, change names and wind down through the year, and the Claude Enterprise (claude.ai) side drifts out of step with the nonprofit's planning app. A volunteer developer wants the app to keep them aligned.

Groups in the Admin API live at `/v1/organizations/rbac_groups`. `GET` on that collection, or on `/v1/organizations/rbac_groups/{rbac_group_id}`, reads groups along with the custom roles attached to each. `POST` on the collection creates a group for a new campaign. `POST /v1/organizations/rbac_groups/{rbac_group_id}` renames one, and `DELETE` on that path deletes it when the campaign ends. Reads need `read:rbac_groups` on the Enterprise Admin API key, and the create, rename and delete calls need `write:rbac_groups`. One step stays manual: attaching custom roles to a group is done in claude.ai organization settings. Claude Console organizations do not have these endpoints.